A plugin whose name passes as one of Anthropic's own, for example a name beginning with `anthropic-`, can still be installed and loaded in Claude Code. Its author runs into the restriction in the plugin commands instead. `claude plugin validate` flags the name with its reserved-name error, and any name that draws that error is refused by both `claude plugin init` and `claude plugin tag`.